**Decision guide: branching on `type` in the Claude beta Messages API**

Many objects in the beta Messages API identify themselves through a `type` field. This guide matches several of them to the fields that code can expect.

**If `type` is `"incomplete_text"`,** the object is a `BetaIncompleteTextBlock`. Read the `text` string, and handle `citations` as either null or an array of `BetaTextCitation`.

**If `type` is `"incomplete_thinking"`,** the object is a `BetaIncompleteThinkingBlock`, and its content is the `thinking` string.

**If `type` is `"incomplete_tool_use"`,** the object is a `BetaIncompleteToolUseBlock`. Expect `name`, `tool_use_id` and a `toolset_name` that may be null. Treat `partial_json` with care, because this string of the input so far may be empty or may be invalid JSON. When the optional `caller` is present, it shows whether the model made the call directly or a server tool made it on the model's behalf.

**If the value is a `BetaIncompleteContentBlock` that matches none of those three,** it is one of the two remaining members of that five-member union, `BetaIncompleteServerToolUseBlock` or `BetaIncompleteMCPToolUseBlock`.

**If the object is an entry of `input_transformations`,** it is a `BetaInputTransformation`, which means either a `BetaThinkingDroppedInputTransformation` or a `BetaThinkingMismatchAllowedInputTransformation`. Its `type` separates two cases: the API altered the request's input before the model saw it, or a block failed a binding check and still reached the model unchanged.

**If the object is a `BetaInputTokensClearAtLeast`,** its `type` is `"input_tokens"`, and its other field is `value`, a number that is 0 or greater.